**Q: A coworker told me Claude Cowork is Enterprise-only. True? And since it handles files on my laptop, can I use it offline on a flight?**

The first claim is wrong, and the offline plan won't work. Claude Cowork, the Claude product that carries out multi-step tasks on your behalf, is available on all paid Claude plans: Pro, Max, Ultra, Team, and Enterprise. You do need one of those paid subscriptions, but it doesn't have to be Enterprise. An active internet connection is required throughout a Cowork session, so the connection has to stay up for the whole task, not only at the start.